**Bring your own client (`oauth.mode` `byo`)**

**Bring your own client** is the OAuth option in Claude Desktop on 3P (third-party) for providers that require a client you register yourself. Its `oauth.mode` is `byo`, and `mode` can be left out of the `managedMcpServers` entry. Set `oauth.clientId` to the ID from the identity provider's app registration. `clientSecret` and `authorizationServer` are added only when the provider also requires the secret.

```json
"oauth": { "mode": "byo", "clientId": "<client-id>" }
```